A music-theory drill asks which chord fits a melody and expects A, B or C. Its request to Claude Opus 4.5 sets `max_tokens` to `1` and ends with the `assistant` message `The answer is (`, a prefill. The developer is switching to Claude Opus 5.6, where the Claude API answers a prefill with a 400 error.

The migration has four steps:

1. Set the model to `claude-opus-5-6` and delete the `assistant` message.
2. In the system prompt (the `system` field), ask for only the answer's letter.
3. Raise `max_tokens` to cover the whole response. Thinking tokens count toward it on models where thinking is always on, such as Claude Opus 5.6, or on by default.
4. Take the letter from the response's `text` block, which can follow a `thinking` block.

Check that text in code, because a system prompt doesn't guarantee how a response starts.